**Can Claude in Slack do things without being asked each time?**

*Every morning somebody on my team mentions Claude and asks for the same summary. It feels silly. Is there a way to have it just happen?*

Yes, and the feature you want is a routine. In Claude Tag, the current generation of the Claude app in Slack, a routine is a task that Claude runs on its own. It can be scheduled, or it can be set to run once. A daily digest is one example and matches what your team is doing by hand. A channel watch is another. To get started, ask Claude in the channel to set up the routine; anyone in that channel can make the request.